Before wiring Claude into a farmers' market point-of-sale app, a Python developer wants a throwaway script showing everything that passes by when Claude uses a function mid-answer. A trivial addition makes a good probe.

The Python SDK's tool runner (beta) executes the function automatically, and `stream=True` exposes each turn's events. In this script `calculate_sum` is a tool defined with the `@beta_tool` decorator:

```python
client = anthropic.Anthropic()
# ...
runner = client.beta.messages.tool_runner(
    model="claude-opus-5-6",
    max_tokens=1024,
    tools=[calculate_sum],
    messages=[{"role": "user", "content": "What is 15 + 27?"}],
    stream=True,
)

for message_stream in runner:
    for event in message_stream:
        print("event:", event)
    print("message:", message_stream.get_final_message())

print(runner.until_done())
```

The outer loop receives a `BetaMessageStream` for every turn. The inner loop prints each event, and the line after it prints the accumulated message for that turn. Once the looping is over, the script closes by printing the result of `runner.until_done()`.